An orchestra's lone developer is drawing up a dependency map for the rehearsal-planning plugins that staff use in Claude Enterprise. The organization supplies its own encryption key, and he wants to mark which plugin data relies on it.

A customer-managed encryption key protects two parts of each plugin version in the Plugins API. The first is the version's files, which are downloaded from `GET /v1/organizations/plugins/{plugin_id}/versions/{version}/content`. The second is a set of five fields on the version:

- `display_name`
- `description`
- `manifest_version`
- `release_notes`
- `components`

His map can show what happens to each part when the key is unavailable. Archive downloads return `400` with `cmek_key_disabled` or `cmek_key_network_blocked`. Reads and lists normally still succeed, with those five fields as `null` and the other fields returned as usual. A `503` is possible on either kind of request. This applies only to organizations that use such a key.